New users may know neither what to try first nor what the plugin can do, so setup of Anthropic's product-legal plugin includes an offer of three commands, unless a concrete first task was already named in the interview. Copy with comparatives, superlatives, claims needing substantiation or promises the product can't keep goes to `/product-legal:marketing-claims-review`. A quick Slack question gets fine, needs a real look, or stop from `/product-legal:is-this-a-problem`. A PRD becomes a memo measured against the review framework and risk calibration through `/product-legal:launch-review`. This offer comes from the cold-start-interview skill, once the profile is written.